For an overview of Monta charge points and their current state, optionally narrowed by site, team or state, a user of the Monta plugin for Claude runs `/charge-points`. To examine a single charge point in depth, including its status, connectors, recent charges, statistics and logs, the command drops the final "s" and becomes `/charge-point`.